**Where to publish authorization server details**

Ben administers his company's identity service, and developers want it to handle sign-in for their new Model Context Protocol (MCP) servers. Clients need to find a description of the service automatically. Ben has drafted a ticket to create an MCP-specific address for it, with a name of his own invention.

No special name is needed. The 2026-07-28 revision of the MCP specification specified that MCP uses the default well-known URI suffix from RFC 8414 (section 3.1) for authorization server metadata discovery (SEP-2351). That suffix is:

```
oauth-authorization-server
```

Metadata discovery is the step in which a client looks up the document that describes an authorization server. Ben closes his ticket and confirms that the identity service serves its metadata under the `oauth-authorization-server` suffix. Client developers use that same default suffix for the lookup.